**Q: Each department at our Claude Enterprise company works in its own claude.ai projects. Could we bill them internally from Anthropic's data, and what else is that data good for?**

Chargeback is one of the intended uses of the Usage and Cost Analytics API (beta): in a Claude Enterprise organization, cost and token usage can be split by claude.ai project and project tag. The API also lets you:

- Attribute spend by dimensions such as workspace, API key, model, service tier, or the identity behind each request. Some apply to one organization type only; `api_key_id` is for Claude Console organizations.
- Spot your heaviest consumers by ranking results on tokens, requests or cost.
- Feed dashboards and finance reports with time series in daily, hourly or per-minute buckets.